# Runbook: rotating secrets and ending sessions on a Claude apps gateway

A Claude apps gateway signs session tokens with the secret in `session.jwt_secret`, and each session has a lifetime set by `ttl_hours`. Developers authenticate through an identity provider (IdP). Select the procedure that matches the goal.

## Rotate the signing secret and keep sessions valid

1. Generate the new secret. Make `session.jwt_secret` an array that lists the old secret first and the new secret last. Roll the deployment.
2. Wait until every replica has restarted. Put the new secret at the front of the array and roll a second time. From here, new tokens are signed with the new secret, and tokens signed with the old one still verify.
3. Wait until every replica has restarted again, then let `ttl_hours` plus a margin pass. Delete the old secret from the array and roll a third time.

| Stage | Contents of `session.jwt_secret` |
| - | - |
| First roll | old, new |
| Second roll | new, old |
| Third roll | new |

## Force every user to sign in again

1. Revoke refresh tokens in the IdP.
2. Replace the entire `session.jwt_secret` value with a new secret.
3. Roll the deployment.

Unlike staged rotation, this procedure keeps no old secret, and everyone has to sign in again at once.

## Offboard a single developer

1. Disable the person in the IdP.
2. Revoke their refresh token.

Access may not stop immediately. Provided the IdP refuses the developer's next refresh, the session ends within the `ttl_hours` lifetime.